# Questions and answers: using Claude for a hard-to-shop-for relative

**Where should I start when I have no idea what someone wants?**
Check what has already been said. In Claude for Desktop on a Mac, add the Read and Send iMessages extension before you begin brainstorming, then ask Claude to look for gift hints. The extension lets Claude search your messages, and a conversation from months back may already hold the perfect idea.

**What if my messages turn up nothing, or I hardly know the person?**
Ask Claude to interview you about them. Instead of supplying a description, you answer Claude's questions. A request can be as short as explaining that you are stuck on your brother-in-law, that you don't know him well, and that you would like questions that might surface a good gift idea.

**Why would an interview help if I am the one with the information?**
Being asked questions makes you think about the person from a different angle. Sometimes the right gift appears only when you are prompted that way, which makes the interview useful when you are drawing a blank.

**Can Claude help after the gift is chosen?**
Yes. Claude in Chrome handles the practical end of shopping: you can use it to buy the items, book pickup, and coordinate with others.

**In what order do these fit together?**
Search your messages first, use the interview for anyone who still has you stuck, and bring in Claude in Chrome once the gifts are decided.